Nobody at the genealogy site remembers retiring the weekly job that summarizes newly scanned parish records, but it has stopped and can no longer be edited.

The job is a scheduled deployment in Claude Managed Agents (beta header `managed-agents-2026-04-01`), which runs an agent on a cron schedule, and it has been archived. Archived is a terminal state: the schedule ends and the deployment can't be modified. Three paths lead there:

1. Someone called `client.beta.deployments.archive(id)`, or sent `POST /v1/deployments/{deployment_id}/archive`.
2. Someone archived the deployment's agent, which archives the deployment in the same operation.
3. Someone deleted the agent. The next scheduled trigger detects the missing agent and archives the deployment at that point.

The second and third paths explain how the job can end without anyone touching it directly, and neither writes a deployment run record. An archived subagent is a different case: it pauses the deployment, which is reversible.